**`prewarm()` in the core entry point (alpha)**

`prewarm()` was added to the `@anthropic-ai/claude-agent-sdk/core` entry point in version 0.3.314 of the Claude Agent SDK for TypeScript, marked alpha.

```ts
import { prewarm } from "@anthropic-ai/claude-agent-sdk/core";
```

A later breaking change in 0.3.327 made `prewarm()`, like `query()` and `startup()`, refuse options that can't be sent to Claude Code, such as an agent with a circular or BigInt field.